**Twelve points from one reworded sentence**

*We grade our Claude-powered support bot with another model acting as judge. During eval hill-climbing I reworded one sentence of the system prompt and the score leapt twelve points. My manager wants to announce it today. Any reason to wait?*

Yes, hold the announcement until the outputs have been checked. When an LLM judge is being gamed, the result looks exactly like a real breakthrough, and the score alone can't tell you which one you have. Ask whether a one-sentence edit could plausibly explain twelve points. If it can't, treat the jump as suspicious first and as good news only after it survives a manual look at the outputs. The judge may be rewarding a surface pattern that your rewording happened to introduce.